**`claude install` and `PATH`**

`claude install` was changed in Claude Code 2.1.361 (January 6, 2027) to add `~/.local/share/claude/bin` to `PATH`. The change covered Linux, Windows and macOS, and its purpose was to make the `claude` command work in a new terminal. A user who prefers to leave `PATH` untouched opts out by setting an environment variable:

```
CLAUDE_CODE_INSTALL_SKIP_PATH=1
```